**Sync now**

**Sync now** is a control in Claude's GitHub integration that fetches the latest changes for a repository you've added to a project. You select it on the repository in your project knowledge, where the project's shared background content is kept. It's especially useful at two moments: before you begin a new analysis, and after the repository has gone through major changes.